Marcus coordinates a warehouse operations team. He keeps a phone reminder for Monday morning whose only purpose is to make him tag Claude and ask for last week's report. He also wishes something would look over the team's tools each day and speak up only when there is a problem.

Both jobs fit routines in Claude Tag. A routine is recurring work that Claude runs on a schedule you choose, and it is meant for work that should happen continuously without anyone asking each time. A weekly report built from the team's tools is a typical case. So is a daily check that posts only when something needs attention.

Marcus can delete the reminder. Instead of tagging Claude for the same task every week, he describes each job and its schedule once, and Claude runs it without him.